**We never call any Safety Cases endpoint. Why does our checklist say to leave the Compliance API enabled?**

*Everything reaches us as files in our bucket on Claude Platform, so it looks like dead weight.*

The checklist is right. With the Enterprise Frontier Safeguards beta, on platforms that have the Safety Cases API, the Compliance API should stay on even when you use only files. One effect of turning it off hits file-based setups directly. On Claude Platform, a request sent while the Compliance API is off has no Transcript in your Case bucket (the bucket in your cloud account that receives readable Safety Cases and Transcripts) and none through the Safety Cases API. Transcripts are part of what you investigate a Safety Case with.